**`client.auth_token` is `nil` when both variables are set (Ruby)**

`client.auth_token` returns `nil` in the Anthropic Ruby SDK release for Claude API version `2026-10-21` if the client was built with no credential and the environment holds both `ANTHROPIC_API_KEY` and `ANTHROPIC_AUTH_TOKEN`. The key is the credential in use.

```ruby
client = Anthropic::Client.new
client.auth_token # => nil
```

The SDK also warns once for each process, on standard error through `Kernel#warn`: `Anthropic: ANTHROPIC_API_KEY and ANTHROPIC_AUTH_TOKEN are both set. Using ANTHROPIC_API_KEY.` Unset the variable you don't use to silence it.